**We lost a CA, have no fingerprint for it, and a proxy is still up. Do I revoke the others at least?**

*I'm the Owner for a Claude Enterprise MCP tunnel, mid-check.*

Revoke no certificate on that tunnel. Your situation meets three conditions together: an extra-CA case applies (a lost certificate authority is one, along with failed or unfinished replacements, a return to the old CA, and installs printing nothing or an unlisted fingerprint), a running proxy might still serve that CA, and its fingerprint isn't on record.

When all three are true, you leave every certificate in place and contact your Anthropic account team. The check doesn't end there, though. You still go through each of the tunnel's tokens.